**Short-answer practice: Claude Managed Agents endpoints and Claude API limits**

A team plans to run agent sessions through the first-party Claude API. Answer each question, then compare with the model answer.

**Question 1.** Which groups of endpoints does the Claude Managed Agents reference describe, and what is their release status?

*Model answer.* There are three: Agents, Sessions and Environments. The Agents API stores reusable, versioned agent configurations. The Sessions API runs stateful sessions in managed cloud sandboxes. The Environments API sets up the sandbox templates for those sessions. All three APIs are in beta.

**Question 2.** Match each path to its group: `POST /v1/environments`, `GET /v1/agents`, `GET /v1/sessions/{id}/events/stream`.

*Model answer.* In order, they belong to Environments, Agents and Sessions.

**Question 3.** A teammate says, "Our usage tier is just a monthly budget." What is missing?

*Model answer.* A usage tier is the level of limits that applies to an organization, and each tier includes two kinds. The teammate has described the spend limit, which caps the monthly cost of API usage. The tier also carries rate limits, which cap requests per minute (RPM) and tokens per minute (TPM).

**Question 4.** The teammate opens `https://platform.claude.com/spending/spend-limits` and cannot find the organization's RPM figure. Why not?

*Model answer.* The Claude Console gives each kind of limit its own page. That address shows spend limits. Rate limits, which is where RPM and TPM belong, appear at `https://platform.claude.com/spending/rate-limits`.